Claude Opus 4.6 made a practical difference for OpusClip's revenue team when it moved over from Claude Opus 4.5, according to Anthropic's case study. The reason given is the larger context window, meaning the amount of material the model can take in at once. With it, the team can feed multiple call transcripts and data exports into a single Claude Code session.